**Telling who made a tool call**

A tool call in the Claude beta Messages API may come straight from the model, or from a server tool acting for the model. To tell these apart, look at the optional `caller` field of the tool use block, as declared on `BetaComputerKeyToolUseBlock`:

```
caller: optional BetaToolUseCaller
```

Its value is one of `BetaDirectCaller`, `BetaServerToolCaller` or `BetaServerToolCaller20260120`, and the union of those three types is what the name `BetaToolUseCaller` stands for.